**Header values used when deleting a vault credential**

Whether the target is the Claude API directly, Claude Platform on AWS, or Google Cloud (Anthropic managed), Anthropic's sample calls for deleting a vault credential send the same version and beta values. The version is given as `anthropic-version: 2026-10-21`. The beta that accompanies these calls to the beta Delete a Credential endpoint is given as `anthropic-beta: managed-agents-2026-04-01`.